Jumping straight to authentication and client creation skips the groundwork for reaching Claude on Amazon Bedrock. In the recorded evaluation of Anthropic's Claude Cookbook guide on retrieval augmented generation (July 2, 2024), the judge model, Claude 3.5 Sonnet, marked an answer incorrect for starting there. Two foundational steps belong before any authentication or client code: installing and configuring the AWS CLI, and installing an SDK.